**Offering Opus 5.6 or Sonnet 5.6 through Claude Platform on AWS**

Developers behind a Claude apps gateway can reach most built-in models on Claude Platform on AWS with no model mapping at all, since the platform understands first-party model IDs. Making Opus 5.6 or Sonnet 5.6 available takes an extra step. Each needs an entry that pairs the key `anthropicAws` with the first-party ID inside `upstream_model`, and those entries go in the `models:` block of `gateway.yaml`.